**Ask a .NET developer: "My colleague's old sample doesn't match my package"**

*Reader's letter.* I want to call Claude from a C# desktop tool. A colleague gave me a sample project that references `Anthropic` version 3 from NuGet, but I have heard the package is now at version 10 or higher. Is it the same library, and what do I need for a first call?

*Answer.* The name is shared, but the libraries are different. Versions 3.X and below of the `Anthropic` package were the tryAGI SDK, built by the community. From version 10 onward, the package is Anthropic's official C# SDK. The tryAGI client moved to `tryAGI.Anthropic`, so if your colleague needs to keep using it, that is the package reference to switch to.

For your own tool, add the official SDK from NuGet:

```bash
dotnet add package Anthropic
```

Check first that your project can use a library that requires .NET Standard 2.0 or later. The SDK provides convenient access to the Claude API from C# and comes with `IChatClient` integration.

Next comes a credential, since the Claude API returns a 401 error to a client that has none. With a Developer API key, you can place it in the `ANTHROPIC_API_KEY` environment variable or assign it to the `ApiKey` property of `AnthropicClient`, the SDK's client class:

```csharp
using Anthropic;

AnthropicClient client = new() { ApiKey = "my-anthropic-api-key" };
```

`ApiKey` has no default value. You may not need it, or its access-token counterpart `AuthToken`, at all: the client is able to pick up a credential from a CLI sign-in or from Workload Identity Federation. If several sources are present on your machine, the SDK's credential precedence settles which one wins.